"Idiomatic speech as if it were a native speaker" is a phrase that developers can put in a prompt to get enhanced fluency from Claude in multilingual output. It belongs to the best practice of providing clear language context, which also covers stating the input and output languages explicitly. A prompt might name Brazilian Portuguese as the output language and then ask Claude to use this kind of idiomatic speech.